Before Claude can act on slides through this marketplace plugin, a presentation must be open in Microsoft PowerPoint, and the add-in inside PowerPoint must be installed, running and signed in. An active license is needed as well. All of these conditions belong to auxi, the plugin that lets Claude work in PowerPoint by way of the auxi add-in.